**Q: Prototype uses Claude Mythos 5.2 with `output_config.task_budget` on the Claude API. Production is Claude Platform on AWS. Does that combination carry over?**

It doesn't. Claude Platform on AWS lists no Claude Mythos model for task budgets, the beta Messages API feature that gives Claude an advisory token allowance across an agentic loop. To keep the task budget in production, pick one of the 11 models listed for that platform:

- Claude Fable 5.2, Claude Fable 5.1 or Claude Fable 5
- Claude Opus 5.6, Claude Opus 5.5, Claude Opus 5, Claude Opus 4.8 or Claude Opus 4.7
- Claude Sonnet 5.6 or Claude Sonnet 5.5
- Claude Haiku 5.5

All 11 also support task budgets on the Claude API, so your prototype can test the same model. The `task-budgets-2026-03-13` beta header is required.